**Confirming that Claude sees the right tool names and descriptions**

When Claude decides whether to call a tool from an MCP server, it goes by the tool's name and description. A developer testing the server as a custom connector should therefore confirm that no advertised tool is missing and that each name and description matches what was written for it. The place to look is the connector's page in Claude, under **Tool permissions**.